CloudTrail logs in your own AWS environment record the callers of two resources used with Enterprise Frontier Safeguards (EFS), which is in beta on Claude Platform on AWS: your Amazon S3 bucket and your customer-managed key. For the bucket, look at `AssumeRole` calls into the IAM roles that setup created. For the key, look at `Encrypt` or `Decrypt` calls. Any caller other than the expected ones should be reported to your Anthropic account team.